`*.amazonaws.com` and `*.googleapis.com` are provider-wide wildcards that can appear among a cloud connection's allowed hosts in Claude Tag's federated agent access. Each one allows every host under that domain, including hosts that the channel's environment doesn't allow. Admins can check each connection in the **Allowed hosts** column of the **Cloud roles** table and replace the wildcard in the **Edit connection** dialog.